**How does the fraud-review agent's tool call actually reach my Python code?**

*I'm following the Claude Cookbook example that pairs Claude Managed Agents with MongoDB Atlas. Six custom tools are declared, but I count only five handlers. Did one get forgotten?*

Nothing is missing. The example, published June 22, 2026, uses a Python dict called `HANDLERS` that lives host-side, meaning in your own process and not in the agent's sandbox. Each key is a data tool's name, and each value is a function that receives the tool input:

```python
HANDLERS = {
    "verify_mandates": _verify_mandates,
    "get_transaction": lambda inp: tool_get_transaction(coll, inp["transaction_id"]),
    "hybrid_search_similar_frauds": _hybrid,
    "detect_fraud_ring": lambda inp: tool_detect_fraud_ring(coll, inp["account_id"]),
    "record_decision": _record,
}
```

The sixth tool, `escalate`, has no entry. An `escalate` call pauses the run so that a human reviewer can make the decision, so no data function answers it.